Only three kinds of Claude Managed Agents resource are supported by the SDK on Amazon Bedrock, where the feature is in beta: agents, sessions and memory stores. When a guide written for the Claude API names them differently, the Amazon Bedrock names take precedence. A Python developer reaches agents at `client.beta.agents`, sessions at `client.beta.sessions` and memory stores at `client.beta.memory_stores`, and a TypeScript developer uses camel case for memory stores, `client.beta.memoryStores`.